Tokens spent on compaction during a Claude Messages API request are left out of the general usage counts on the request's OpenTelemetry span, so `gen_ai.usage.input_tokens` and `gen_ai.usage.output_tokens` don't show them. The `anthropic.messages.create` span reports them separately. Compaction input, with cache reads and cache writes included, goes in `anthropic.usage.compaction.input_tokens`, and compaction output goes in `anthropic.usage.compaction.output_tokens`. On a request where no compaction took place, neither attribute is set.